**Two failures covered by Risk detection troubleshooting**

*Risk detection troubleshooting* is a guide for self-hosted Claude Managed Agents that explains how to fix two failures. The first is a check that didn't run, a check being Claude's review of new or changed agent sessions. The second is an email that didn't arrive. Risk detection emails you when a daily check finds new high-risk sessions or pauses an agent, and sending these alerts requires a mail server connected to your server.